A real estate site generates listing descriptions with Claude. Each prompt has a brand voice guide, five model listings, the date, and one property's details. The developer wants to avoid reprocessing the repeated part and needs to decide where the cutoff belongs.

Claude prompt caching has one placement rule. Pick the set of requests that should share a cache, find the last block whose prefix (all content from the start through that block) is identical among them, and put `cache_control` there. A cache entry is a hash of that whole prefix, so including anything that varies prevents a match.

For the listing generator, the voice guide and examples are the static prefix. The date and property details are a varying suffix, in the same category as timestamps, per-request context and an incoming message. The marker goes on the fifth model listing, at the end of the static part, and not on the property block.